Darnell manages spending for an engineering group and asks why a teammate's script printed "$1.14" before a model change. He wants to know what the number covers and whether it reflects the company's own rates.

The figure comes from `estimated_cache_write_usd`, an input field of the `PreModelSwitch` hook in Claude Code v2.1.251 or later, which runs before a requested switch. It estimates, in US dollars, the cost of writing `context_tokens` (the tokens the next request re-sends) into the new model's prompt cache at the rate for `cache_ttl`, the cache lifetime. The next response is excluded. It remains an estimate because the server may not have to re-cache the entire context.

The `pricing` field answers his second question:

- `"configured"`: the organization's own rates, when it has configured them
- `"catalog"`: list price
- `"default"`: an assumed rate, used when the new model has no known price